Most of this semester's students in an immigration clinic have never handled a live case, and their professor wants to see every letter and filing before it leaves, with a record of what she signed off on. The matching option in Anthropic's legal-clinic plugin is the formal review queue, one of three supervision styles offered in Part 3 of `/legal-clinic:cold-start-interview`.

Under this style, student output that is client-facing or court-bound goes into a queue. The professor reviews it and approves or edits it, and then it is released. Every approval is logged, which gives her the record she wants. Choosing this style turns on the `supervisor-review-queue` skill; the other two styles, configurable flags and lighter-touch, do not add the queue. The interview then asks her what should trigger a flag.